The `fallbacks` parameter can still be used in an application that has adopted client-side fallback, the beta Claude SDK middleware for retrying refused requests on listed models. The condition is that the request carrying `fallbacks` goes out from a client with no middleware. If the request has to use the client that has the middleware, remove `fallbacks` from it. Leaving both in place makes the SDK raise an error before the request is sent.